**For Claude Haiku 5.5 pricing, what exactly counts as the "prompt" when the size cutoff is checked? Only the new text I send?**

All of the request's input tokens count, not only the new text. Claude Haiku 5.5 has two sets of per-token prices, and a request whose prompt is over 100,000 tokens is billed at the higher set. The prompt length adds up three kinds of input: uncached tokens, tokens read from the prompt cache (cache reads) and tokens being stored in it (cache writes).

Take a request with 60,000 tokens read from cache, 30,000 written to cache and 15,000 uncached. Its prompt length is 105,000 tokens, so it pays the higher prices. Trim the uncached part to 5,000 and the total is 95,000, which falls under the lower set.